A catering company opens a fresh Slack channel for each large event. Its automation creates the channel and immediately tries to give Claude the menu and supplier tools there, but it has no API identifier to send for the new channel.

The automation is attaching a Claude Tag Bundle, a named set of access such as connectors and repositories. In the Claude Tag API, which is in beta and available to Claude Enterprise organizations only, a channel or workspace has an ID only after it is set up for Claude Tag. Attaching a Bundle never sets a channel up, so the attach request can't double as the setup step.

The order to follow is setup first, then lookup, then attachment. Once the event channel is set up, the automation finds its `slch_` ID, which differs from Slack's own ID, and sends that as the target.